A hard spend cap on every session, a sandbox that cannot reach the open internet, and credentials held in a vault outside that sandbox are the limits placed on an agent that fixes Sentry production errors through pull requests. Developers run its setup in Claude Code, using Sentry's Agent Plugin. These details describe Managed Agents: Sentry Autofix, a Claude Managed Agents project in Anthropic's claude-quickstarts repository.